# How to inspect a project's memory and stop sharing it

These steps are for users of Claude Desktop on third-party (3P), where each project holds its own memory: the notes that Claude saves while it works in that project.

## Know the default

In Claude Desktop 20.10192.0 or later, a project's memory is shared until someone separates it. Claude can read your notes from outside the project during project work, and it can read the project's notes during your other chats and tasks, including scheduled tasks. Claude only reads across that line and doesn't alter the notes on the other side. In a project chat, and in a project's Chat conversations in Claude for Government, Claude reads only the project's memory.

## See what the project has saved

1. Open the project's page.
2. Click the **Memory** row.
3. Click a file to read it.
4. To find the file on disk, right-click it and select **Copy path**.

## Correct or remove a note

Editing and deleting happen elsewhere. Where your configuration turns on the Claude tab, go to **Settings > Your Claude** and click **Open** next to **Claude's memory**. A project's notes appear under the project's name, and you can edit or delete each one there.

## Separate this project's memory

1. Open the project's page.
2. Click the **Memory** row.
3. Turn off **Use account memory**.

The toggle covers that one project. To separate a second project, repeat the steps on its page.